**Q: Which `access_policies` mistakes does the claude-for-msft-365-install build script warn about?**

`access_policies` is the Claude Office add-in's list of allow/deny statements, and the script checks each statement against the grammar. It warns on a bad `effect`, an unknown resource type, an unknown identifier type, a missing or duplicate operator (each identifier takes exactly one), and a `file_path` identifier on an `uploaded_file` resource, since uploads have no path. It also warns on a statement that has a label-name rule (`mip_label_name`) with no GUID rule (`mip_label_guid`) beside it. A statement whose only identifier is this one draws that last warning:

```json
{ "type": "mip_label_name", "startsWith": "Confidential - " }
```

Adding each sublabel's `mip_label_guid` to the same resource is the fix.